A clinical note says "June 2020" and the extracted record says "2020-06-01"; a drug name is redacted and the record holds a plausible drug anyway. In both cases the schema required a field that the note did not supply, and the extracting model filled the gap. The `failure-modes.md` file of Anthropic's clinical-note-extract skill lists this as failure mode 2, required-field fabrication, and matches it to Rule 2, which makes null the default.